Processing a large dataset chunk by chunk, handling entities one at a time, or analyzing data across many entities in one extended session can outgrow a context window. Periodically condensing the history into a summary lets such work continue past the typical 200k token limit. In the Claude Agent Python SDK, that mechanism is automatic context compaction, switched on with `compaction_control`. A November 24, 2025 Claude Cookbook tutorial counts iterative data processing and extended analysis sessions among its ideal uses, while sending Opus 4.6 users to server-side compaction.